**Read and write calls fell in mid-December**

*Claude Enterprise Analytics API connector usage: `read_call_count` and `write_call_count` dropped on December 14, 2026, while `unclassified_call_count` climbed. Did behavior change?*

Not necessarily. For dates before December 14, 2026, most connector use in Cowork cloud sessions (those in Anthropic-managed environments) is left out of each connector's `distinct_user_count` and `unclassified_call_count`. It is also left out of `distinct_connectors_used_count` in user activity, under `cowork_metrics` and `chat_cowork_unified_metrics.sessions`, so a user can show calls with zero distinct connectors on one day. Those numbers can rise on December 14 with unchanged use, and read and write counts can fall as some calls move to `unclassified_call_count`. Earlier dates aren't restated, so avoid comparing totals across that date.